**Mock connectors in the launch-your-agent skill**

Anthropic's launch-your-agent is a Claude Code skill, published in the GitHub repository anthropics/launch-your-agent as an unmaintained reference implementation. It helps a technical founder build an agent on Claude Managed Agents, starting with a small first version called v0. One of its reference files, `mock-connectors.md`, handles a particular obstacle: the founder wants the agent to reach an outside system, such as Slack, email, an issue tracker, their own backend or a brokerage, and that connector can't be wired in the current session. The file lists three causes. The credential may not be on hand, OAuth may be too slow, or the founder may simply want to keep moving.

Two responses are ruled out. Claude should not drop the capability, and it should not pretend that the connector exists. The skill's instruction is to "Mock it, visibly," under the heading "design now, wire later." The aim is a v0 that already behaves as if the connector were there, so that the later version is a swap and not a redesign.

The skill defines two ways of mocking. The outbox mock is the default, and it works unattended and on deployments. The custom-tool mock is meant for a founder who wants to feel the interaction live.

Both styles come with the same two duties. Claude tells the founder which mock it used and why. It also records the route to the real connector in NEXT-DIRECTIONS, naming three things: which MCP server, which vault credential type and which gate.